**Q: The Claude Compliance API returned an empty `tags` for a project. That means nobody tagged it, yes?**

Not necessarily. The `tags` field in the Claude Compliance API's project details is a map in which each tag key's text points to its value's text. It comes back empty when tags aren't served for the project, so an empty map doesn't always mean that the project has no tags. Two situations can produce the same empty result: the project has no tags, or its tags aren't being served. Code that reads `tags` from a `ProjectRetrieveResponse` should avoid treating emptiness as proof that the project is untagged.